Dana inherited an older booking assistant built on Claude 3 models. Reading its logs, she notices that when a customer forgot to give a date, one configuration asked a follow-up question while the other simply filled in a guess.

The difference comes from how the two models handled tool calls, the requests a model makes to use a tool, when information was missing. According to an evaluation answer in the Claude Cookbook guide "Retrieval augmented generation" (July 2, 2024), Claude 3 Opus was more likely to ask for clarification. Claude 3 Sonnet was more likely to infer or fill in the missing information on its own.

Between those two models, Claude 3 Opus was therefore the closer match for an assistant that should ask before booking. These were tendencies rather than guarantees, and the comparison was written for the older Claude 3 models only.